An Identity Assertion JWT Authorization Grant (ID-JAG) from an external workforce identity provider is not itself the access token for an MCP server: under Enterprise-Managed Authorization, the MCP client swaps it for one using the JWT bearer grant. For B2B projects on Stytch, that swap yields a Stytch access token, and accepting ID-JAGs has Available status. The Stytch feature responsible is Connected Apps.